**Q: First thing to do with my document in RAG?**

Split it into manageable chunks. In the Claude Academy course "Claude with Google Cloud's Vertex AI", step one of the five-step RAG (retrieval-augmented generation) flow uses section-based chunking, which divides a document into its logical sections so that each one can be processed individually. The Python example applies this to a file named report.md with the course's helper function:

```python
chunks = chunk_by_section(text)
```

Here `text` is the document's text and `chunks` holds the resulting sections. In the following step, each chunk is converted into an embedding, a numerical representation of its semantic meaning, and then stored in the vector database.